# Order of events when Claude helps with the assistant-ui × Claude Managed Agents quickstart

The quickstart in `managed-agents/assistant-ui` of anthropics/claude-quickstarts is a database-free Next.js chat app. The assistant-ui library renders all of it, each conversation gets its own Managed Agents session running a spreadsheet analyst, and the session list serves as the sidebar. Its CLAUDE.md lays out a sequence for Claude to follow when a user asks to set the app up, get it working or debug it.

**First, the `/claude-api` skill.** Claude invokes it before doing anything else. CLAUDE.md treats it as the source of truth for the SDK calls in `app/api/` and the fields in `agents/` and `environments/`, covering agents, environments, sessions, events, files and resources. Its warning reads: "Don't guess field names; the beta surface moves."

**Second, `./skill.md`.** Claude reads this file and walks the user step by step through the Setup checklist in it. When something is off, Claude consults the file's Gotchas and its debugging table.

**Third, extensions.** Only once the base app works does Claude offer additions and ask which the user wants, if any. One of them is a memory store, attached when a session is created:

```
resources: [{ type: "memory_store", ... }]
```

With it, the analyst remembers conventions for a given dataset from one chat to the next. Claude pulls the exact shape from the skill's `shared/managed-agents-*.md` docs.